**AppArmor on Ubuntu and the Claude Desktop Code session sandbox**

AppArmor can block the Claude Desktop Code session sandbox on Ubuntu 24.04 and later, even with the `bubblewrap` and `socat` packages installed. Shell commands then either fail or run unsandboxed. The remedy depends on the release. Adding an AppArmor profile for bubblewrap allows the sandbox on Ubuntu 24.04. On Ubuntu 26.04, that added profile can be replaced by Ubuntu's own AppArmor profile for bubblewrap after any reboot or AppArmor reload, at which point shell commands fail again.